`fastModePerSessionOptIn` is a Boolean Claude Code setting, allowed in any settings file (user, project, local or managed), with a default of `false`. When it's `true`, a saved `fastMode: true` no longer turns on fast mode (speed at a higher cost per token) at session start, so each person runs `/fast` in every session where they want it. One exception remains: a `fastMode: true` passed with the `--settings` flag still counts for that session, unless managed settings are what set `fastModePerSessionOptIn`.

```json
{
  "fastModePerSessionOptIn": true
}
```